Tired of updating job records by hand, a landscaping contractor named Luis asks whether Claude could simply change entries in his main business software on its own, without checking with him each time.

What he describes is a write connector with no approval gate, and the build-connector skill in Anthropic's Small Business plugin lists it as a gotcha, one of its named failure modes. A write connector can change data as well as read it, and an approval gate is a pause where the owner confirms a change first. The skill's reason is that a connector able to modify the system of record unattended "can do damage nobody notices for weeks."

Building write access with no gate just because the owner asked for it is the bad pattern. The skill directs Claude to gate every write and to state in the gate what will change.